A user who remembers when a meeting took place, who attended it, or what it was about has a way to look it up from Claude, since date, participants and topics are all supported ways of finding meetings. Full transcripts, summaries and action items can be accessed as well. The tools for both jobs are provided by Otter's MCP Server, which the Claude marketplace lists under the name Otter.ai.